**I've filled in the agent, tunneled MCP server and environment. What's left before the session starts, and how can I tell the tunnel works?**

Review **Credential vaults** in the Claude Console's **Create session** dialog box first. Vaults hold credentials, such as one for an MCP server that requires authentication. Remove any that this Claude Managed Agents session doesn't need. If a vault remains, select the checkbox confirming that you are authorized to use it. Then click **Create session**; the Console saves the agent and opens the session.

To test the connection, ask the agent to use one of the MCP server's tools. You should see a tool call followed by its result. MCP tunnels on Claude Platform are in research preview.